A security reviewer at a logistics firm, Gabriel Turner, wanted to know whether anyone outside Anthropic had tried to break the automated check that decides which of Claude's commands go ahead. One outside group had. Anthropic worked with Apollo Research, a UK-based AI safety startup, on a two-week pilot that red-teamed Claude Code's auto mode, the setting that routes each tool call through a classifier in place of a permission prompt. Apollo injected synthetic attacks into real coding trajectories, that is, into records of actual coding work. The pilot ran across three datasets: one covering broad failures, one on data exfiltration, and one on safety-related threats. Anthropic described the pilot in its August 7, 2026 announcement that auto mode would become the default in Claude Code.